**Top-level array as an MCP tool's output schema: allowed?**

Allowed. In the Model Context Protocol (MCP) specification version 2026-07-28, a tool's `outputSchema` can use `"type": "array"` with `items` describing each element. A `list_users` tool can declare:

```json
"outputSchema": {
  "type": "array",
  "items": {
    "type": "object",
    "properties": {
      "id": { "type": "string" },
      "name": { "type": "string" },
      "email": { "type": "string" }
    },
    "required": ["id", "name", "email"]
  }
}
```

The `structuredContent` field of its result is then a JSON array, with no enclosing object:

```json
"structuredContent": [
  { "id": "1", "name": "Alice", "email": "alice@example.com" },
  { "id": "2", "name": "Bob", "email": "bob@example.com" }
]
```

Because the schema is declared, the server MUST return structured results that conform to it.